Opus and Sonnet together account for eleven of the models that Claude Managed Agents (beta) supports. The seven Opus IDs are `claude-opus-5-6`, `claude-opus-5-5`, `claude-opus-5`, `claude-opus-4-8`, `claude-opus-4-7`, `claude-opus-4-6` and `claude-opus-4-5-20251101`. The four Sonnet IDs are `claude-sonnet-5-6`, `claude-sonnet-5-5`, `claude-sonnet-5` and `claude-sonnet-4-6`. Of these eleven, only `claude-opus-4-5-20251101` has a date in its ID.